**A 400 when trying to drop one workspace**

Amara runs platform operations at a university lab. She wants a student sandbox workspace taken off a telemetry destination, the place that spans are sent to. Her request is well formed and both IDs are correct, yet it comes back with status 400.

The cause is how the destination chooses its workspaces. Its `workspaces.type` is `all`, and a destination of that type keeps no workspace list. The Claude API's Remove a Telemetry Destination Workspace endpoint, `DELETE /v1/organizations/telemetry_destinations/{destination_id}/workspaces/{workspace_id}`, removes an entry from a list, so it returns 400 for such a destination.

The endpoint applies to destinations that have a list, under `include` or `exclude`. A 404 would have told Amara something different: that the workspace wasn't on the list. The OpenTelemetry export guide covers choosing the workspaces of a destination.